**Troubleshooting: token counts look doubled in a streamed fallback response**

*Applies to server-side fallback on Claude Platform (beta, header `server-side-fallback-2026-07-01`), where the API retries a refused request on another model.*

**Symptom.** A streamed response switched models midway. Adding up the entries in `usage.iterations` gives a larger total than the top-level `usage`, and the first model's text seems to be counted two times.

**Cause.** Both observations are expected. In a stream, whatever the first model wrote before declining is recorded as that model's output tokens, and it is recorded again as part of the fallback model's input tokens. The gap between the totals has its own explanation: top-level `usage` reports just the attempt that produced the returned message and never merges tokens across models, while `usage.iterations` holds one record per attempt.

**Is the first model's text charged?** Yes. An attempt that declines partway through its output is billed, as is the attempt that goes on to answer. Turning streaming off does not remove the charge for partial output, because a non-streaming response that omits that output still bills for it.

**What to check next.** Look at the cache fields on the fallback attempt's entry. The API applies fallback credit automatically, and the credit appears there as cache reads where cache writes would otherwise be, so compare `cache_read_input_tokens` with `cache_creation_input_tokens`. The credit can be zero. It is also absent on turns served by sticky routing, the mechanism that skips the first model on later turns that keep `fallbacks`.

**Fix.** Compute cost from `usage.iterations`, one entry at a time, and use the top-level counts only to describe the answering attempt.